After reviewing a demand letter that his restaurant chain received, an in-house counsel asks what comes next. He might push back in writing, or he might strike first by taking formal action.

The cease-desist skill of the ip-legal plugin, in Anthropic's anthropics/claude-for-legal repository, treats these outcomes differently in receive mode. If the triage memo recommends responding firmly, the skill tells Claude to offer to chain into send mode, pre-populated with the response context:

```
/ip-legal:cease-desist --send
```

If the recommendation is instead to pre-empt with a declaratory judgment (DJ) action or a TTAB cancellation, Claude is not to draft it. It is to escalate to outside counsel, as named by the IP litigation row of his practice profile.